**Is `not yet due for renewal; skipping` an error? That's what I got from a manual certificate renewal on our Claude Enterprise MCP tunnel, and I expected a new certificate.**

It isn't an error. The setup component's renewal writes `not yet due for renewal; skipping` when the tunnel's server certificate has more than 30 days left. When a renewal succeeds, the log shows `certificate renewal completed successfully`.

Those two lines are the ones to look for on both Helm and Docker Compose. On Helm, they appear in the log of the Job that you create from the `mcp-tunnel-cert-renew` CronJob. On Docker Compose, they come from the `renew-cert` run of the `setup` service.